`inference_geo` is a field of the `usage` object in a Claude Messages API response (`POST /v1/messages`). It gives the geographic region where inference was performed for the request. Its type is string or null, so code that reads `usage.inference_geo` has to accept a null value as well as a region string.